**Q: I gave Claude my own script for a QuickDesign ad. I assume it won't bother asking whether I want speech, right?**

Correct. Under the QuickDesign CLI skill (`quickdesign`, in anthropics/claude-plugins-community), a script supplied by the user is a strong signal for a spoken video. So are the phrases "talking-avatar", "creator says", "voiceover", "explainer" and "ad with script". With any of these, Claude skips the spoken-or-silent question that it would otherwise raise for vague requests. It builds the script, places it in the plan summary that precedes every video generation, and generates with `generate_audio: true`, writing the speech as a quoted line inside the prompt. The plan summary still has to appear before any credits are spent.